Dmitri, an infrastructure engineer, works on a network that limits outbound traffic. Every morning he launched his coding assistant and then watched it sit frozen for minutes before he could type anything. His habit was to start it and go make coffee.

His setup matched a bug in Claude Code on Bedrock. He used an `awsCredentialExport` helper for his AWS credentials, and his network had restricted egress, meaning limits on outgoing connections. Claude Code 2.1.206, released July 9, 2026, fixed a multi-minute startup hang that occurred with exactly that combination: Bedrock, an `awsCredentialExport` helper and a restricted-egress network.

The remedy is to be on 2.1.206 or later. Dmitri runs `claude --version` to see what he has installed and updates Claude Code if the number is lower.